The `to_relative_coordinates` function in Python accepts a point from a Claude API response plus the width and height of the image you uploaded, and returns a pair in [0, 1]. Internally it asks `resized_size` for the size Claude processed and divides `x` and `y` by it. Both functions are your own code. The defaults match standard-tier models; use `max_edge=2576` and `max_tokens=4784` for high-resolution-tier models, since mismatched limits silently shift results. It does not apply to PDF uploads.

```python
import math


def count_image_tokens(width: int, height: int) -> int:
    return math.ceil(width / 28) * math.ceil(height / 28)


def resized_size(
    width: int,
    height: int,
    max_edge: int = 1568,
    max_tokens: int = 1568,
) -> tuple[int, int]:
    def fits(w: int, h: int) -> bool:
        return (
            math.ceil(w / 28) * 28 <= max_edge
            and math.ceil(h / 28) * 28 <= max_edge
            and count_image_tokens(w, h) <= max_tokens
        )

    if fits(width, height):
        return (width, height)
    if height > width:
        resized_h, resized_w = resized_size(height, width, max_edge, max_tokens)
        return (resized_w, resized_h)

    aspect_ratio = width / height
    lo, hi = 1, width
    while lo + 1 < hi:
        mid = (lo + hi) // 2
        if fits(mid, max(round(mid / aspect_ratio), 1)):
            lo = mid
        else:
            hi = mid
    return (lo, max(round(lo / aspect_ratio), 1))


def to_relative_coordinates(
    x: float,
    y: float,
    original_width: int,
    original_height: int,
    max_edge: int = 1568,
    max_tokens: int = 1568,
) -> tuple[float, float]:
    resized_w, resized_h = resized_size(
        original_width, original_height, max_edge, max_tokens
    )
    return (x / resized_w, y / resized_h)
```